A system prompt, a user message or a reply from Claude is never saved as raw text by Anthropic for the purpose of explaining prompt cache misses on the Messages API. What gets saved in their place is limited to token-count estimates and cryptographic hashes. Anthropic puts that data to no use beyond matching one request against the next. This stored set of hashes and estimates is the fingerprint behind cache diagnostics, the feature enabled by the `diagnostics` request object.